**The `<athlete_information>` tag in a meal plan prompt**

`<athlete_information>` is a custom XML tag used in a prompt that asks Claude to generate meal plans. It encloses four interpolated fields, each filled from `prompt_inputs` when the prompt is built:

```
<athlete_information>
- Height: {prompt_inputs["height"]}
- Weight: {prompt_inputs["weight"]}
- Goal: {prompt_inputs["goal"]}
- Dietary restrictions: {prompt_inputs["restrictions"]}
</athlete_information>
```

The tag makes it clear to Claude that everything inside is external input about the athlete, and that this input should inform the meal plan it produces.